A summary alone is enough to restart a Claude message thread after threshold compaction (beta), yet it is also possible to bring the last few turns along unchanged. Order matters in the create request: the summary comes first, the kept turns follow, and a `user` message closes the list. The summary is the `compaction` block in its own `assistant` message. If the model has preserved thinking, remove `thinking` and `redacted_thinking` blocks from the copied turns.